Choosing a region for the key that wraps your Anthropic data keys is a decision about latency. On Claude Enterprise and Claude Platform, every encryption operation is processed by Anthropic in a US region. You may still keep the key outside the US and accept the added delay. To find the lowest-latency regions, check the setup page that Anthropic provides for your key management service under customer-managed encryption keys (CMEK).